Seeing each message of a tool loop as it arrives, or steering the conversation along the way, means keeping the runner instead of awaiting it straight away. In the Anthropic TypeScript SDK, store the value that the beta `toolRunner()` method returns, loop over it, and await it afterwards.

```ts
// anthropic: an Anthropic client; weatherTool: a runnable tool from betaZodTool
const runner = anthropic.beta.messages.toolRunner({
  model: 'claude-sonnet-5-6',
  max_tokens: 1000,
  messages: [{ role: 'user', content: 'Is it foggy in San Francisco?' }],
  tools: [weatherTool],
});

for await (const message of runner) {
  console.log('intermediate:', message);
}

const result = await runner;
```

The iterable object is a `BetaToolRunner`.